# Troubleshooting Claude Code dynamic workflows (Python Agent SDK)

Dynamic workflows let Claude Code orchestrate many subagents from a JavaScript script that Claude writes. These entries cover common surprises.

## The SDK still reports an old version after an upgrade

Dynamic workflows require Claude Code CLI v2.1.154 or later, which ships inside `claude-agent-sdk` 0.2.90 and up. Install with `pip install -U "claude-agent-sdk>=0.2.90"`. A notebook kernel that imported an older release before the upgrade has to be restarted before Python picks up the new one. This check catches the problem:

```python
import re
import claude_agent_sdk

version_match = re.match(r"(\d+)\.(\d+)\.(\d+)", claude_agent_sdk.__version__)
sdk_version = tuple(int(g) for g in version_match.groups()) if version_match else (0, 0, 0)
assert sdk_version >= (0, 2, 90)
```

## Only some of the planned agents are running

That is the concurrency limit at work. The runtime keeps up to 16 agents active at a time and queues the remaining work until a slot frees up. On a machine with limited CPU cores the number is lower than 16. Separately, no run can exceed 1,000 agents.

## The agents are not using the session's model

Check whether `CLAUDE_CODE_SUBAGENT_MODEL` is set. This environment variable overrides the model of every agent in the workflow at once. The script can also route an individual stage to a different model.

## Token usage is far higher than expected

Many subagents use substantially more tokens than a single-agent session. Reconsider whether the task needs a workflow. It earns the expense when the task is too large for one context window, when structure has to enforce verification, or when you want to keep the orchestration.